**Capping spend on a flashcard check**

A language-learning app lets teachers press one button to verify a whole flashcard deck. A small deck costs little, but a 4,000-card deck sends many agents to work at once, and the developer wants a ceiling before launch.

The check uses a workflow run in Claude Managed Agents (beta): the agent writes a program that runs many agents, and the server executes it in the background. Every agent in that run uses tokens, so its spending is not limited to the main conversation. A session budget is the control to set. It caps the session's spend, with workflow runs included in the total.

Mind the unit when choosing the amount, which is expressed in cents. A budget of "500" means $5, so a developer who enters "5" intending five dollars has allowed five cents.